**Q: Tier and speed are two separate fields in the Claude beta Messages API usage object, yes? I noticed "standard" listed twice.**

Yes, they are separate fields of `BetaUsage` that happen to share one value name. `service_tier` says which tier the request used, and `speed` gives the inference speed mode used for the request.

```
service_tier: "standard" or "priority" or "batch" or null
speed: "standard" or "fast" or null
```

A `"standard"` value means the standard tier in the first field and the standard speed mode in the second. `"priority"` and `"batch"` belong only to `service_tier`, `"fast"` belongs only to `speed`, and both fields can be null.